The text editor tool received an update on July 28, 2025, identified on the Claude Platform by the version string `text_editor_20250728`. The update brought two changes. It fixed some issues from previous versions of the tool, and it added a parameter named `max_characters`. That parameter was optional, and it allowed developers to control the truncation length applied when viewing large files.